Lena is writing an editor plugin that reaches a tool server whose endpoint lives at `/mcp`. The server rejected her tokenless call without saying where its sign-in details are published, and she has two candidate addresses to try. She wants to know which goes first.

The authorization discovery flow in the Model Context Protocol (MCP) specification, version 2026-07-28, starts with the address that includes the endpoint's path. When the 401 response has no `resource_metadata` URL, Lena's MCP client first asks the MCP server for:

```
GET /.well-known/oauth-protected-resource/mcp
```

If that succeeds, the response is the protected resource metadata, a document that contains the authorization server URL. The same pattern maps `https://example.com/public/mcp` to `https://example.com/.well-known/oauth-protected-resource/public/mcp`. One exception matters for a plugin that connects to many servers: this sub-path probe does not apply when the MCP server is hosted at the root.